Finishing all six migration steps for a `limited` cloud sandbox in Claude Managed Agents (beta) does not mean the sandbox has stopped talking to the Claude API. The final check confirms only that no listed call and no other organization's API key is left. Code that authenticates as the organization running the session, or as an organization on its trusted list, may go on sending requests. Those requests are the remaining calls, and a separate job should move them out of the sandbox too.